Building an embedded or automated participant for a Zoom meeting calls for something other than REST calls, since Zoom's REST API cannot be used to enter a meeting as a client would. The end goal determines the choice. Embed, join and start flows point to the Meeting SDK, while bot-style patterns point to the Linux Meeting SDK or, for media access, RTMS. These typical options are set out in the partner-built Zoom plugin for Claude, in its REST API skill's clarification of "Join via API".